A `claude://` Code link written for desktop may include parameters that have no effect on a phone. When such a link reaches the Claude mobile app on iOS or Android, where Claude Code access is needed for it to work, two parameters are ignored because they are desktop-only. Anyone building one link for mobile users can leave out those two, `folder` and `file`.